At a makerspace, members reserve the laser cutter through a script that makes two requests to Claude: one to get the booking call, one to report the outcome. The developer configured the first carefully and wonders which settings the second should repeat.

Ring 1 of the Claude Platform tutorial "Build a tool-using agent", a Python program with one tool, one call and one result, repeats all of them. Both the initial request and the follow-up pass `tool_choice={"type": "auto", "disable_parallel_tool_use": True}` together with the same model, token limit and tool definitions. Only `messages` differs: the follow-up adds Claude's earlier response and the `tool_result` block holding the tool's output.

```python
followup = client.messages.create(
    model="claude-opus-5-6",
    max_tokens=1024,
    tools=tools,
    tool_choice={"type": "auto", "disable_parallel_tool_use": True},
    messages=messages,  # original message, assistant response, tool result
)
```

The makerspace script can mirror this by using those four arguments in both calls.